**It's a read-only scope, so is pasting the `read:academy` key into our shared config file fine?**

*It only lists course progress, which seems harmless to me.*

Don't do that. An Enterprise Admin API key with the `read:academy` scope exposes more than progress: anyone who has it can read your Claude Enterprise members' email addresses and their Claude Academy course records. Store it in a secrets manager.

Anthropic's samples for the Admin API enrollments endpoint keep the key out of the code by reading it from the `ANTHROPIC_API_KEY` environment variable. In the Python SDK sample, the client is created with no key argument:

```python
import anthropic

client = anthropic.Anthropic()  # key comes from ANTHROPIC_API_KEY
```